**Questions and Answers on Voyage AI Embeddings**

The answers below reflect the embeddings guide in Anthropic's Claude Cookbooks repository, which covers Voyage AI's models for turning text into vectors of floating point numbers.

*Does Voyage make only general-purpose models?*
No. Besides describing Voyage's embedding models as state of the art, the guide says the company offers models customized for particular industry domains such as finance and healthcare. It also offers models that can be fine-tuned for your company.

*What does `input_type` change?*
It tells Voyage what kind of text you are sending. Under the default of `None`, the embedding model encodes your text directly. Under `query` or `document`, Voyage first prepends a special prompt and then passes the extended input to the model.

*When is it worth setting?*
The guide recommends it for retrieval and search use cases, when encoding queries or documents, to enhance retrieval quality.

*Can vectors made with `input_type` be used together with vectors made without it?*
Yes. The guide states that embeddings generated with and without the argument are compatible.

*How do I find out how many tokens an HTTP request used?*
Look in the JSON response. It includes a `usage` object with a `total_tokens` field, as in this excerpt from a request for two sample strings:

```
"model": "voyage-2",
"usage": {
  "total_tokens": 10
}
```

*Where are the vectors in that response?*
They are in the `data` array, where every item has an `embedding` and an `index`. At the top level the object also contains `"object": "list"` and the `model` name.